# Troubleshooting: a Claude Code hook never fires

A hook is an action that Claude Code runs on an event such as `PreToolUse`, and its `matcher` selects the tool names it applies to. When a hook stays silent, run `/hooks` to see the active hook configurations, then check four causes.

**The hook lives in its own file.** Neither project nor user configuration has a standalone hooks file. Move the definition under the `"hooks"` key in `settings.json`. A separate `hooks/hooks.json` is loaded only for plugins.

**The matcher is an array.** Listing tools as a JSON array looks natural, but the field takes one string, with `|` between the tool names.

```
Never fires:  "matcher": ["Edit", "Write"]
Works:        "matcher": "Edit|Write"
```

**The matcher uses a comma on an older version.** From v2.1.191 onward, Claude Code reads `,` as a list separator equivalent to `|`. Versions before v2.1.191 evaluate the comma as a literal character, so the following matcher matches nothing there:

```
"matcher": "Edit,Write"
```

Replace the comma with `|`, or upgrade Claude Code.

**The tool name has the wrong case.** Matching is case-sensitive, and tool names begin with a capital letter: `Bash`, `Edit`, `Write`, `Read`. A matcher of `"bash"` never matches, so write `"Bash"`.

If `/hooks` lists the hook and the matcher passes these checks, start a session with `claude --debug` and trigger the tool call to watch the hook evaluation live.